# Worked example: a running Claude conversation needs a file-reading tool

An agent on the Claude API (raw HTTP) is forty turns into a conversation with replayed `thinking` blocks. Its developers now want shared notes to arrive through a file-reading tool that the conversation never declared. A thinking block is checked against the conversation before it, and adding a tool to `tools` counts as an edit to that conversation.

**Case A: `tools` already holds a non-deferred tool.** The agent has an ordinary search tool, so the deferred route is open. The harness appends the file reader with `defer_loading: true` and announces it with a `tool_addition` block, under the beta `mid-conversation-tool-changes-2026-07-01`.

**Case B: no non-deferred tool exists.** The deferred route is unavailable. The harness waits for a point between tool rounds, moves the notes' text out of `system` or the opening message, deletes every earlier `thinking` and `redacted_thinking` block, and adds the reader as a regular tool in that same request. The strip happens once and is recorded.

**Sending the betas for case A.** The team also wants drop reports, so two names travel in one header:

```
anthropic-beta: mid-conversation-tool-changes-2026-07-01,thinking-binding-controls-2026-08-01
```

Keeping them on one comma-separated line is the portable habit, because Google Cloud would read only one of two such headers. Claude Platform on AWS, Microsoft Foundry, Google Cloud and Claude in Amazon Bedrock's `bedrock-mantle` endpoints all use this header. Amazon Bedrock's InvokeModel API wants the names in the body instead:

```json
{
  "anthropic_beta": [
    "mid-conversation-tool-changes-2026-07-01",
    "thinking-binding-controls-2026-08-01"
  ]
}
```

Before porting the agent, the team confirms that the target platform accepts both betas. Names do not change between platforms, but acceptance does vary.